`contact_center_preference:read:admin` and `contact_center_preference:write:admin` are the Zoom classic OAuth scopes for Contact Center preferences, and every API associated with them concerns system statuses. As the Zoom plugin's classic scopes reference in anthropics/knowledge-work-plugins lists them, the read scope covers List system statuses and Get a system status. The write scope covers Create a system status, Update a system status and Delete a system status.